An exception thrown by the scoring function reveals nothing about whether the model answered well. Say a Claude API application returns a very long answer during an eval and the scorer dies while processing it. The defect belongs to the scorer, and logging a model failure would put the blame in the wrong place. The correct record for that case is `status: error`.